A real-estate listings startup found a useful skill in Anthropic's open-source `anthropics/skills` repository. Its developer would rather not copy the folder in, yet fears that upstream commits will alter the agent without warning.

`ant apply` covers both concerns. Under `skills` in an agent file, a reference can be a GitHub URL of this form:

```text
https://github.com/<owner>/<repo>/tree/<branch>/<dir>
```

The CLI downloads that directory and uploads it as a skill. Although the URL names a branch, the skill is pinned to the commit resolved at that time, so later pushes to the branch have no effect on ordinary runs. To take newer commits, the developer opts in:

```bash
ant apply --upgrade
```

The same URL form works for a private repository once `GITHUB_TOKEN` is set.